**Chatting with an AI only helps while I'm at my desk. Is there a next step?**

*I've used AI chat for a good while, but I still steer every single message. Does the Claude Academy course for scientists go beyond that?*

It does. AI Fluency for Scientists (beta) names the same limit: in a chat you direct each step, so the time savings last only as long as you are there. The part called "Learn to work agentically" shows how to hand over a whole workflow and how to tell whether the result can be trusted. You finish it with two things: a tested skill that does part of your work the way you would do it, and an agent that reports on your field every week.